**The `report` query: polling for a finished TRES Finance export**

The `report` query is what the tres-cost-basis skill, in the TRES Finance plugin for Claude Code, tells Claude to poll after triggering an export. Claude is to repeat it about every 10 seconds, ordered by `"-created_at"`, until `status` is `"DONE"`, and to present `downloadUrl` only then. While the status is `IN_PROGRESS`, the file has not yet been written to S3 and the link returns a NoSuchKey error.

```graphql
query Reports($limit: Int, $offset: Int) {
  report(limit: $limit, offset: $offset, ordering: "-created_at") {
    totalCount
    results {
      id
      name
      status
      downloadUrl
      createdAt
    }
  }
}
```